After a Claude Managed Agents (beta) agent writes a program that takes many agents through phases and merges their results, the server executes that program in the background. The threads involved are open for reading but closed to follow-up messages from the agent. None of them needs manual archiving, because the server archives each by the time execution ends. The program is a workflow, and its execution is a workflow run.